`CLAUDE.md` in Anthropic's `anthropic-sdk-typescript` repository distinguishes two kinds of request header. A header that holds a list of values is appended to and de-duplicated, and it is not overwritten. A header that holds a single value works the opposite way: it is replaced rather than appended to, so that it is never sent twice.